**Foundry inference on Anthropic's own infrastructure**

Using Claude through Microsoft Foundry, for example as the provider for Claude Desktop on 3P (third-party mode), does not necessarily place inference on Azure. One of the two Foundry hosting options routes prompts and completions to infrastructure that belongs to Anthropic, where inference takes place. A customer gets this behavior by choosing Hosted on Anthropic for the model deployment.